**Could someone show me a complete authorization server metadata document that works with a lazy-auth Claude connector? I'm not sure which fields belong in it.**

Here is the RFC 8414 metadata from the TypeScript example server for lazy authentication, the setup where sign-in waits until a protected tool is called:

```ts
function authorizationServerMetadata() {
  return {
    issuer: BASE_URL,
    authorization_endpoint: `${BASE_URL}/authorize`,
    token_endpoint: `${BASE_URL}/token`,
    scopes_supported: ["profile", "orders:read"],
    response_types_supported: ["code"],
    grant_types_supported: ["authorization_code", "refresh_token"],
    token_endpoint_auth_methods_supported: ["none"],
    code_challenge_methods_supported: ["S256"],
    client_id_metadata_document_supported: true,
  };
}
```

Claude reads this document to find the `/authorize` and `/token` endpoints. It checks two values, `"none"` in `token_endpoint_auth_methods_supported` and `client_id_metadata_document_supported: true`, before it uses a Client ID Metadata Document, in which its `client_id` is an HTTPS URL.